A broken code sample in a Claude Academy lesson, such as one relying on a deprecated flag, doesn't block anyone from completing the course; there's no need to pause until it's corrected. To get the problem in front of the content team, a learner sends the name of the course, the lesson, and the failing sample through the support messenger in the page's corner.